Rafael has tuned Claude Code's shortcuts and colors, and Claude has built up notes about his game project over many sessions. He searches the repository for these files so that he can commit them, and finds none.

All three exist only at global scope, under `~/.claude/`, and are not committed:

- `projects/<project>/memory/` holds auto memory, the notes that Claude writes to itself across sessions.
- `keybindings.json` holds custom keyboard shortcuts.
- `themes/*.json` holds custom color themes.

The memory path names a project, but it still sits in the home directory, where each project gets its own memory directory keyed by the repository path. For context that teammates should receive through git, Rafael writes it into the project's `CLAUDE.md`, which is meant to be committed.